A role with Chat and Code execution and file creation is enough to keep a member's previous Cowork cloud tasks working in a Claude Enterprise organization; scheduled ones additionally call for Scheduled tasks on the role. Admins don't have to leave Cowork or Cowork in the cloud enabled for the sake of these cloud tasks. What keeps them running is Chat and Cowork unified, the new unified Claude experience that joins chat and Cowork.